When Claude 2.1 was able to answer a long context question but held back, Anthropic found that a minor prompt update changed the result. Its explanation, given on December 6, 2023, was that pointing the model toward relevant sentences first overrides the hesitation to rely on one sentence, particularly a sentence that looks out of place in a long document. The update consisted of opening the model's response with "Here is the most relevant sentence in the context:".